**Keeping a coordinator on the newest version of an agent**

To have a Managed Agents coordinator follow new versions of an agent that it spawns, a Terraform configuration passes along that agent's read-only `version` attribute, which starts at 1 and increments when the agent is modified. Any explicitly supplied version number has a minimum of 1. The value goes in the optional `version` field, next to the agent ID in `id`, inside the `multiagent.coordinator.agents.agent` block of the Anthropic Terraform provider's `anthropic_beta_agent` resource.

```terraform
agents = [
  { agent = { id = anthropic_beta_agent.reviewer.id, version = anthropic_beta_agent.reviewer.version } }
]
```